A used-book marketplace prices estate lots with an agent, and its Python backend needs a loop that receives jobs and starts a container for each without executing any tools itself.

The Python SDK's mid-level poller for self-hosted Claude Managed Agents does this. `client.beta.environments.work.poller()` takes `environment_id` and `environment_key`, along with the options `drain`, `block_ms`, `reclaim_older_than_ms` and `auto_stop`.

```python
client = anthropic.AsyncAnthropic(auth_token=environment_key)

async for work in client.beta.environments.work.poller(
    environment_id=environment_id,
    environment_key=environment_key,
    block_ms=None,
    reclaim_older_than_ms=2000,
    drain=True,
    auto_stop=False,
):
    if work.data.type != "session":
        continue
    start_container(work)  # the marketplace's own function
```

These settings poll without blocking, re-claim items leased to a dead worker, finish once the queue is empty and leave the stop call to the container. The environment key belongs to this orchestrator. `start_container` must not forward it, since it covers every session; the container gets `work.secret` as `ANTHROPIC_WORK_SECRET`.